**An exception to the repeated-block thresholds**

The repeated-block thresholds of Claude Code auto mode pause the mode after 3 blocks in a row or 20 blocks in total by the classifier, the model that reviews Claude's actions in place of the user. One kind of denial is left out of the counting. When a safety check separate from auto mode refuses the classifier's own request, Claude Code doesn't count the resulting denial toward either threshold.